After a missed deadline, a vice president asks a product manager why nobody warned her. He points to a line near the bottom of last week's upbeat report that read "There might be some delays". The stakeholder-update skill in Anthropic's product-management plugin lists four common mistakes in risk communication, and his report can be checked against them. The first is burying risks in good news; important risks should lead. The second is vagueness, and the fix is to specify what, how long and why. The third is presenting a risk without a mitigation, since every risk should come with a plan. The fourth is waiting too long. On that last point the skill says: "A risk communicated early is a planning input. A risk communicated late is a fire drill."